Time spent connecting and negotiating TLS counts against your AI security server's deadline, just like the time spent transmitting the request and returning the answer. With the default of 5,000ms, a slow handshake leaves less room for scanning the transcript. An administrator can move the limit anywhere between 1 and 10,000ms, and whatever is chosen also governs tool call frames. In Inference hooks, the Claude Enterprise-only feature that asks your server to allow or deny requests, this limit is called the verdict timeout.